No saving came from a tighter output cap on Anthropic's internal repository tasks. Claude Opus 5.5 cost $5.38 USD per solved task at both 16,384 and 64,000 tokens, while solving 57.6% and 75.6%; the lower cap ended 25% of its attempts. Claude Fable 5.2 lost 85% of attempts at 16,384 (20.3% solved, $27.96 USD each), against 77.4% at $24.42 USD for 64,000 and 78.2% at $24.52 USD for 128,000. These are list prices at default Messages API effort, from separate runs per model, so cross-model comparison does not apply. The varied setting was `max_tokens`.